Error C2259, "cannot instantiate abstract class", appears in Zoom Windows SDK builds when a listener class leaves out pure virtual methods, the ones marked `= 0` in an SDK interface. The Windows build-errors guide in the Zoom plugin for Claude shows it with these messages:

```
Error C2259: 'MeetingServiceEventListener': cannot instantiate abstract class
Error: pure virtual function "IMeetingServiceEvent::onUserNetworkStatusChanged" has no overrider
Error: pure virtual function "IMeetingServiceEvent::onAppSignalPanelUpdated" has no overrider
```

Its solution is to implement all pure virtual methods from the SDK interface.